An engineer sizing memory for a Windows capture service asks how many bytes one 1920 by 1080 frame occupies and in what order its parts are stored.

The Zoom plugin's troubleshooting guide for the Zoom Meeting SDK on Windows works through this example for YUV420 (I420), the format of the SDK's raw video frames. A frame with width 1920 and height 1080 totals 3,110,400 bytes:

```
Width: 1920, Height: 1080
Total bytes: 1920 * 1080 * 1.5 = 3,110,400 bytes
```

The data is laid out as three consecutive planes. The Y plane comes first and holds 1920 * 1080 bytes. The U plane follows with 960 * 540 bytes, and the V plane comes last with another 960 * 540 bytes. The figures 960 and 540 are half the width and half the height, matching the formula `(width/2) * (height/2)`.